A setting that could not be read does not surface as a failure in Security posture results from the Compliance API. Its control is rated `descriptive`, alongside controls that are only reported, so the way to find it is to search for `status` `not_evaluated`. A second trap concerns manual controls that nobody can attest to. The Security posture page labels them Descriptive and does not count them, yet the response rates them `not_attested`; their `status` is `attestation_not_enabled`.